**Q: I'm new to SSH remote sessions in Claude Desktop. The connection works, then I get "A required sandbox isn't available". What does that mean and how is it fixed?**

Claude Code quit during startup because it requires a sandbox that isn't available on the host you connected to. The card's details state the reason, and the remedy depends on the host:

* **Linux, with `dependencies are missing` in the details**: the administrator checks the host first and then installs the sandbox dependencies. After that, you send a message in the session.
* **Windows**: Claude Code reports no sandbox on Windows, so move to a macOS or Linux host.

Ignore the hint `Set sandbox.failIfUnavailable=false to allow unsandboxed execution` if it appears, since following it turns the requirement off.